Daniel is writing an internal guide that tells engineering teams how to isolate Claude Code. He has entries for the lighter options and needs a clear rule for when the heaviest setup is worth its cost.

The rule concerns the dedicated virtual machine, and it has two triggers. A team should choose a VM when its security policy requires kernel-level separation between the agent and the host, or when no host-level approach meets its compliance requirements. The host-level approaches are the built-in sandboxed Bash tool and the sandbox runtime (a beta research preview), which both run on the host operating system without containers. A VM differs because it has its own kernel and isolates a full operating system. Daniel's guide should also note that setup effort is high, and list cloud instances, local hypervisors, and microVMs such as Firecracker as ways to provide one.